**Q: Upgrading to Claude Opus 4.5 on Amazon Bedrock, and now I have to pick an endpoint type. What am I trading off?**

You're weighing routing control against price. Starting with Claude Opus 4.5, Claude Sonnet 4.5, and Claude Haiku 4.5, Bedrock has two endpoint types. A global endpoint routes dynamically for maximum availability. A regional endpoint guarantees that data is routed through specific geographic regions, and it includes a 10 percent premium over the global endpoint.

Pick regional when you want that routing guarantee and accept the extra cost; otherwise global is cheaper. Before writing code, check whether your integration calls `bedrock-mantle` or `bedrock-runtime`, because the implementation guidance for global versus regional endpoints depends on which one you use.